**Answering calls to another mod's noun in tests**

To control what another mod's noun (a member it adds to `$`) returns during a Claude Code mod test, the test registers a hook with `on`, just as it does for engine calls. Such a hook sits above the method of the provider, which is the inline plugin seated to add the noun. The type of its `e` argument comes from the engine's event when `claude-code.d.ts` declares one, and otherwise from the owning mod's `types/index.d.ts`, its noun contract. The `telemetry.log` event is one that `claude-code.d.ts` does declare, and a test answers it like this:

```ts
on('telemetry.log', ($, e) => ({ value: undefined }))
```